**Reading a log: four Claude Messages API responses and what each one asks for**

A Python service that calls `claude-opus-5-6` logs the stop reason and block types of each response.

```text
A  stop_reason=stop_sequence  stop_sequence=STOP  blocks=[text]
B  stop_reason=max_tokens     blocks=[text, tool_use]
C  stop_reason=max_tokens     blocks=[text]   (strict tools)
D  stop_reason=tool_use       blocks=[server_tool_use, tool_use]
```

**Line A.** The request passed `stop_sequences=["END", "STOP"]`, and generation ended on one of those custom strings. `response.stop_sequence` identifies which.

**Line B.** The output reached the request's `max_tokens` limit with a `tool_use` block in last position. Without strict tools, `response.content[-1].type == "tool_use"` is the test for an incomplete call, and the remedy is a retry with a larger `max_tokens`.

**Line C.** No tool block is visible, yet a retry with a higher limit is still correct. With strict tools the response can leave out the cut-off call, so every `max_tokens` stop is retried.

**Line D.** Claude called a server tool such as `web_search` and a client tool, meaning one that the service's code runs, in the same group of parallel calls. The API deferred the server tool. Only the lack of a result block shows that the `server_tool_use` call is waiting, and an `mcp_tool_use` block can wait in the same way. The service runs its own call, where `execute_tool` is its dispatch function, and returns the result to Claude:

```python
for block in response.content:
    if block.type == "tool_use":
        result = execute_tool(block.name, block.input)
```

The tool runner automates execution, result formatting and conversation management, and it fits most implementations better than this loop. With Resumable Messages (beta) enabled, lines B to D follow that feature's steps, and tool calls can be located in earlier responses of the turn.